**The entity-compliance skill: an overview**

A company with several legal entities faces a scattered set of recurring obligations: annual reports, franchise taxes, Statements of Information and biennial filings. Every entity in every state follows its own schedule and carries its own consequences for a missed deadline. The entity-compliance skill, part of the corporate-legal (Corporate Counsel) plugin in Anthropic's GitHub repository anthropics/claude-for-legal, was written to keep track of this.

The skill is an entity compliance tracker. It builds a file called `compliance-tracker.yaml` from the entity table in the user's practice profile, calculates filing deadlines by entity and jurisdiction, and surfaces what is due in the next 30, 60 or 90 days. The design is deliberately lightweight. A single YAML file records what is due, when, and for which entity. The user owns that file, Claude updates it on command, and the user exports it when it has to be shared.

Its description lists the phrases that should bring the skill into use: "entity compliance", "filing deadlines", "annual reports due", "entity tracker", "what filings are due", "entity health" and "good standing".

The dates come with a caveat. The deadlines in the skill's reference table reflect publicly available requirements as of the skill's build date, and state filing requirements and due dates can change. The skill puts its warning in bold: "Always confirm deadlines with your registered agent or directly with the relevant Secretary of State before relying on them for compliance purposes."